Someone who wants to see their own Claude API keys, or create a new one, is pointed to a different place than the Admin API's Retrieve API Key endpoint. That beta organization endpoint looks up a single key by ID and is meant for managing keys programmatically. For viewing or creating one's own keys, the destination is the API keys page in the Claude Console.